**Private Claude projects are off limits to an Admin API key doing tagging, right?**

No, they're within reach. An Admin API key that has the project tag scopes reads and sets tags on projects throughout its organization, and that includes private projects. The exception is projects that return a `404` error, which the key can't read or tag.

The restriction you may have in mind belongs to the claude.ai interface, where only people who can edit a project can set its tags. That limit doesn't apply to the Admin API key. Project tag management in the Claude Admin API is a beta feature, with the beta header `ce-project-tags-2026-10-09`.